At a five-person software startup, the founder, Dana, does several jobs at once: she sells, interviews customers and attends the daily team check-in. Each conversation leaves writing to do afterward, and she asks what recorded meetings could practically be turned into.

The Claude marketplace listing for Read AI, an AI meeting notetaker that brings transcripts and summaries into Claude, suggests five uses. A user can draft follow-up emails from a sales call, or turn a customer interview transcript into product requirements. A week of standups can become a recap. The last meeting can supply context when preparing for the next one. Call notes can be used to update a CRM, the system where a company tracks its customers. The listing places all of this work inside Claude, so Dana would connect Read AI and do these tasks there.